GitHub failing or refusing Claude's requests can interrupt an update to a Bundle's repositories, and so can a check that Anthropic couldn't finish. Some of the update, or all of it, may already be saved at that point. For a Bundle's plugins, the failure comes from Anthropic being unable to read the list or finish a check, and the requested change may have been saved anyway. The Claude Tag API, which is in beta and open only to Claude Enterprise organizations, reports each of these situations with HTTP status `503`.